**Why swapping packages may not complete a move off the Claude Code SDK**

Improved isolation and explicit configuration were the reasons for making the renamed SDK incompatible in some respects with its predecessor. Code written for the Claude Code SDK can therefore need edits beyond new package names and imports: a Python options type has a new name, and Claude Code's system prompt must now be requested explicitly. These breaking changes arrived with v0.1.0 of the Claude Agent SDK.